**Letting an agent consult a store without adding to it**

Some memory stores (beta) in Claude Managed Agents should be readable by a session but never grow through it. A shared glossary that sessions only look things up in is one example. An oversized older store is another: it stays attached for what it knows, while a fresh store attached beside it receives all new content and the agent reads from each. For both, the session attaches the store with `read_only` access.